Every time Owen starts a new planning chat about his AI Fluency workshop for apprentice electricians, he retypes the same paragraphs about his class size, schedule and learners. He forgets a different detail each time.

The final step of "Mapping Your Teaching Context", the Lesson 1 exercise in Claude Academy's course on teaching AI Fluency, replaces that habit with a teaching context document. After discussing his situation with Claude or another AI assistant, Owen asks it to synthesize the discussion into a structured summary of his teaching context. He reviews the summary to make sure that it captures all essential elements. He then saves the document and reuses it when starting new teaching conversations with his AI partner, such as those in lessons 2 and 3 of the course, so that context is established quickly.